**Python MCP client: how do I see which protocol version got negotiated?**

Read the `protocol_version` attribute of the connected `Client`. In the Model Context Protocol (MCP) Python SDK, `Client` agrees a protocol version with the server when it connects, and `client.protocol_version` holds the result afterward. The Python "Build an MCP client" tutorial, written for SDK 2.4.0 or higher, prints it next to the names of the server's tools:

```python
response = await self.client.list_tools()
print(
    f"\nConnected over protocol {self.client.protocol_version} with tools:",
    [tool.name for tool in response.tools],
)
```

In this code, `self.client` is the connected `Client`. With `mode="auto"`, the SDK's default, the client probes `server/discover` and falls back to the 2025-11-25 handshake, so the printed line tells you which version was agreed.